`compact-2026-09-04` is the beta header for compaction on demand, which Claude Fable 5.2 supports. With it, you pick the moment when older turns get replaced by a summary. Like mid-conversation tool changes, it helps keep history append-only. The API's prefix check requires this on Claude Fable 5.2: it tests whether the `system` prompt, the `tools` or an earlier message changed before a thinking block, and a failure returns a 400 error. Availability by model and platform is listed per feature.